# Design Note: Planning Cloud Account Links for a Multi-Cloud Claude Deployment

**Goal.** We use Claude on AWS, Google Cloud, and Microsoft Azure, and want our approved Anthropic programs to apply there. Anthropic can't recognize a cloud account as ours until we prove that we administer it. The result of that proof is a linked cloud account. Linking also fits any account that sends user profile IDs from Amazon Bedrock or Claude Models on Google Cloud (Google managed).

**Capacity.** The default is 10 linked accounts per cloud, shared among organizations that are linked together in the Verification Portal, where Anthropic's programs are requested. Past the limit, the portal reports "Account limit reached".

**Reversibility.** Each account belongs to a single organization at a time, so we decide its owner before linking. Unlinking or moving it is something only Anthropic can do. The verification access we grant is different: it gives Anthropic read access that varies by cloud, and we can remove it later.

**Exceptions to the standard setup.**

- If our customers use Claude through our product on Claude in Microsoft Foundry, our Anthropic account team links the Foundry organization, and we leave the Azure subscription unlinked on our side.
- Getting Enterprise Frontier Safeguards (EFS) or zero data retention (ZDR) on Amazon Bedrock means starting the link from AWS. EFS and ZDR for end customers each have a procedure, while ZDR for our own use begins with asking the account team.

**Later additions.** If Claude Platform on AWS or Claude Models on Google Cloud (Anthropic managed) is set up after linking, a refresh re-verifies the account and links its new Claude Platform organization to ours. We can't reverse that link ourselves, so the check for reasons to wait comes first.